The ad bill at a bicycle shop keeps arriving, but the owner suspects that part of the money buys clicks that never turn into sales. She wants to find where it leaks, on Google and on Bing, without handing over the power to edit her accounts unchecked.

Adspirer Search Ads, a Claude plugin made by Adspirer, provides a command aimed at this problem:

```
/wasted-spend
```

The command finds Google Ads and Microsoft Advertising spend that is not converting. Search terms, keywords and campaigns are the examples that Adspirer's listing gives of where it looks. It then proposes fixes, and those fixes are applied only after the user approves. The shop owner therefore sees the proposals first and decides which ones go ahead.